Growth numbers, customer feedback and competitor moves could arrive as three separate reports, but Anthropic's Small Business plugin combines them into a single brief. The numbers come from the `growth-pulse` skill, the customer voice comes from the `review-reputation` skill, and a scan of the web supplies the competitor part. The skill that runs this chain and does the merge is `marketing-monday`, which its own description presents as the Monday brief's growth twin.